**I've just started using the claude-for-legal litigation-legal plugin. When I ask for the hold status report, what am I going to see at the top?**

The report template for `/legal-hold --status` begins with a dated title and then a table called "Active holds." Each row is one matter, shown by its slug (the matter's short identifier), along with the date the hold was issued, the last refresh, the next refresh, the number of custodians, and a status. A refresh is a periodic reaffirmation of the hold, and custodians are the people told to preserve material. The status takes one of three values: ok, refresh due or overdue.

```markdown
## Active holds

| Matter | Issued | Last refresh | Next refresh | Custodians | Status |
|---|---|---|---|---|---|
| [slug] | [date] | [date] | [date] | [N] | [ok / ⚠️ refresh due / ❌ overdue] |
```